**I assume I have to switch the Carbone Skill on by name every time I want Claude to use it?**

No. The Carbone Skill, the official Claude plugin for the Carbone templating language, activates automatically when you ask about Carbone templates or document generation. Its listing suggests these prompts:

- "Create a Carbone DOCX invoice template with line item loops and a total"
- "How do I use conditional formatting in a Carbone XLSX template?"
- "Add date and currency formatters to this Carbone template"
- "Design a Carbone PPTX template that loops over slides with dynamic images."

None of them mentions the skill itself; each simply describes a Carbone task.